**Q: Prerequisites for Linked billing? Both our side and the customer's, please.**

Linked billing, the Claude Platform OAuth feature where customers pay for their Claude usage in your product through their own Claude organization, has three requirements.

On your side:
- An OAuth app, which is your product's registration with Anthropic.
- An identity provider that issues tokens to your back end.

On the customer's side:
- A Claude organization that pays Anthropic directly.

Check that last condition early, since it depends on how the customer pays Anthropic and your own setup can't satisfy it. Claude Platform OAuth is in beta, so its endpoints, parameters, and behavior can change, and it might not be suitable for production use.